Claude Opus 4.8, Claude Opus 4.7, Claude Opus 4.6 and Claude Sonnet 4.6 are the Claude 4-series models listed for data residency, the Claude Platform feature whose `inference_geo` parameter controls where inference runs. All four appear on the Claude API, Claude Platform on AWS and Claude Models on Google Cloud (Anthropic managed). No Opus or Sonnet model earlier than 4.6 is on any list. Older models do not support the parameter, and requests to them that include it return a 400 error.